**Q: I'm building a live preview of agent messages in PHP and was about to write my own code to stitch the deltas together. Does the SDK already have something for that?**

It has a helper for this. Version 0.37.0 of the Anthropic PHP SDK, released on 2026-07-16, added a session delta accumulator for `agent.message` previews. That release also added support for MCP Tunnels (MCP is the Model Context Protocol) and for dreaming.

The release just before it, version 0.36.0 on 2026-07-02, added the `agent-memory-2026-07-22` beta header. The date inside that header's name is later than the date of the release that added it, so copy the value exactly as written.